Anthropic's case study on Panorama, a K-12 education company using Claude in Amazon Bedrock, describes two structural obstacles in schooling. One is data fragmentation, in which critical student data sits in numerous disconnected systems; it creates barriers to identifying struggling students and providing timely support. The other is that 14,400 districts operate independently, so no centralized approach exists for addressing widespread educational challenges.